**Where remote connector calls are checked**

Every call that Claude makes to a remote connector is checked by Anthropic outside the cloud sandbox in which Claude does its code and file work. The rules applied are the organization's connector policies: per-role restrictions, Needs approval, and Blocked. Members don't sign in separately either, because tenant restrictions, SCIM provisioning, and SSO through SAML or OIDC carry over. These security controls describe Chat and Cowork unified, the unified Claude experience for Claude Enterprise organizations.